**Preparing the gateway and devices before the built-in check ends**

Administrators who run Claude Desktop on third-party (3P) through an LLM gateway have a deadline: their organization's gateway and devices need to be prepared before Auto mode's built-in safety check, a review that blocks risky actions by Claude, comes to an end. Users aren't blocked in the meantime and may continue their work, though they should pass the news on to whoever manages the app or the gateway. What signals the deadline is a Claude Desktop message that gives an end date for the built-in check.